Directory sync (SCIM provisioning) in Claude for Government makes the agency's directory the source of truth for as long as sync is connected. A role or seat tier that an administrator sets by hand can be overwritten during that time. Lasting changes belong in one of two places: the directory itself, by changing the group in the identity provider, or the organization's group mappings, which tie directory groups to seat tiers and roles.